**Decision guide: what the Resolves to URL of a tunneled MCP server requires**

When you add a server behind an MCP tunnel (research preview on Claude Platform) to a Claude Managed Agents session in the Claude Console, the server card shows a **Resolves to** line. It is built from three parts: the subdomain that your proxy's `routes` map points at the server, the tunnel's assigned domain from the **Connection** section of its detail page, and the path the server expects. With **Subdomain** `wiki` and **Path** `mcp`, the result looks like `https://wiki.abcd1234.tunnel.anthropic.com/mcp`. Two decisions use that value.

**Does the upstream server require authentication?** The tunnel only transports traffic and does not log in to the server. Any credential goes in a vault.

- OAuth or bearer token, and the card shows **Connect**: click it and save a credential in a vault.
- OAuth or bearer token, and the card shows **Needs vault**: go to **Credential vaults** and add a vault containing a credential for the **Resolves to** URL.
- No authentication: disregard both **Connect** and **Needs vault**.

**Does the environment block MCP servers?** Select one in the **Environment** field and look below it.

- No warning: continue.
- A warning: click **Edit environment**, which opens in a new browser tab. Under **Networking**, put the host part, such as `wiki.abcd1234.tunnel.anthropic.com`, in **Allowed hosts**. The recommendation is to keep **Allow MCP servers** unchecked. Click **Save** and go back to the original tab.

The credential is tied to the **Resolves to** URL, while the allowed-hosts entry takes the host from that line.